To get a 3D model from an image of a metal part, an app using the Claude API can first have Claude describe what the image shows. That description becomes the basis for a request that Claude model the object using the CadQuery library. A rendering is created next, and Claude is asked to grade it against the original image. Any issues send the process back to modeling for fixes. These four steps and their loop form the image-to-CAD workflow.